On the train home, Devon, a freelance illustrator on an Ultra plan, searches the Claude app on his phone for a way to set up a personal page under his own handle. He finds nothing.

What he wants is a Claude profile with a username, the unique public @name that appears in a link such as claude.ai/u/your-username. Profiles aren't available in Claude Mobile, which explains the empty search. His plan is the right one, since Claude profiles and usernames are in beta on Ultra plans. He can go to claude.ai, sign in, click his initials or name in the lower left corner, and select "Create Claude profile."

Letting other people see the page has its own conditions. Making a Claude profile public requires a Pro, Max, or Ultra plan, and it isn't available in all regions.